**Q: Oops. I ran `./scripts/link` in anthropics/anthropic-cli and forgot to pass anything. What did it point to, and how do I back out?**

With no arguments, the script defaults to `../anthropic-go`. The job of `./scripts/link` is to link the `ant` Claude Platform CLI against a different version of the Anthropic Go SDK, and it can take either a repository version or a local path, so `../anthropic-go` is the path it falls back on when you give it neither. To reverse the link, CONTRIBUTING.md in anthropics/anthropic-cli says to run the companion script:

```sh
$ ./scripts/unlink
```